Contact mapping is Step 5 of the buyer-list skill in the Investment Banking plugin of Anthropic's anthropics/financial-services repository, and it covers Tier 1 buyers, the top-ranked group contacted first. For each one it records four items: the key decision maker (CEO, Corp Dev head, Partner), the relationship status (existing relationship, cold outreach, need introduction), known preferences or constraints (size, geography, structure), and the best approach channel.